The Activity Feed, the Compliance API's record of what changed, when, and who changed it, does not carry Security posture activities for every organization. Security posture is the claude.ai page that compares Claude settings with Anthropic's recommended security controls. For an organization on a plan other than Claude Enterprise, or for a Claude Console organization, the feed records no Security posture activities at all.